In an Anthropic-hosted cloud environment, the hosting environment manages a Claude Code cloud session's API connection. A repository therefore can't adjust that connection through its committed settings. Claude Code skips the proxy and TLS variables it finds in the `env` block of the repo's `.claude/settings.json`. Examples of the ignored keys are the mTLS client certificate variables and `NODE_EXTRA_CA_CERTS`.